**My Agent Skill has `docs/file1.md`, `docs/file2.md` and a `doc2.md`. A reviewer flagged the names, but who cares what they're called?**

Your reviewer has a point, because Claude moves through a Skill directory like a filesystem and reads files on demand. Names should indicate content: `form_validation_rules.md` says what's inside, and `doc2.md` doesn't. The same goes for directories, which should be structured by domain or feature so that material can be discovered. A layout such as `reference/finance.md` and `reference/sales.md` is the good pattern, and `docs/file1.md` with `docs/file2.md` is the bad one. After renaming, test with real requests to confirm that Claude can navigate the new structure.